`pinterest-ads-attribution` is a skill included in the Pinterest Ads Optimizer - Automations.app plugin, which is listed in the Claude marketplace on claude.com. As the listing describes it, the skill reconciles Pinterest Ads conversion and revenue reporting with a second set of numbers, either GA4 (Google Analytics 4) or aggregate order data. Like the plugin's other 11 skills, it is read-only.